**Streaming thinking summaries with the Claude API**

Streaming thinking summaries is a pattern for applications that use thinking, the Claude API feature that lets Claude reason before it answers. The application displays a summary of Claude's thinking as that summary arrives, and afterward it displays the answer. Writing the summary carries no charge, although the full thinking is billed as output tokens. During streaming, `output_tokens_details`, which holds the count of thinking tokens, arrives only in the final `message_delta` event.